**I run identity for a large org. Which MCP group talks about single sign-on and token exchange, and does it design the auth spec itself?**

The Model Context Protocol (MCP) Enterprise Interest Group discusses enterprise-managed auth patterns under its enterprise authentication and identity scope. The topics are identity provider (IdP) integration through SSO, SAML and OIDC, token lifecycle management, On-Behalf-Of (OBO) token exchange flows, and fine-grained authorization with Rich Authorization Requests (RAR). It does not design the auth specification. The group gathers requirements on these topics to inform the Authorization Interest Group (Authorization IG) and related SEPs, the proposals for specification changes. Proposing auth protocol changes and writing or owning SEPs are both outside the Enterprise IG's scope.